Yesterday a data science student's notebook ran cleanly. Today she reruns it from the top, and the upload step fails with an error containing "cannot reuse".

The cause is a naming rule for custom skills, the expertise packages you upload to the Claude API: they cannot have duplicate display names. In the Claude Cookbook custom skills tutorial (October 15, 2025), an upload error containing "already exists" or "cannot reuse" means a skill with that name is already there. Either change `display_name` to something unique, for instance by adding a timestamp or version number, or delete the existing skill first with the Python SDK:

```python
import os
from anthropic import Anthropic

client = Anthropic(api_key=os.getenv("ANTHROPIC_API_KEY"))

for skill in client.skills.list(source="custom").data:
    if skill.display_name == "Financial Ratio Analyzer":
        client.skills.delete(skill.id)
```

Deleting a skill also deletes all of its versions. The tutorial recommends deletion for testing, and it names a third option: updating the existing skill with a new version.